**Where do currency effects show up on the cash flow statement template in Anthropic's financial-statements skill, and how does the statement end?**

They get their own line after the operating, investing and financing sections. The indirect-method reference format in the skill, which ships in the finance plugin of the knowledge-work-plugins repository, finishes like this:

```
Effect of exchange rate changes on cash

Net Increase (Decrease) in Cash and Cash Equivalents
Cash and cash equivalents, beginning of period
Cash and cash equivalents, end of period
```

The exchange rate effect sits outside all three activity sections. Below it, the format reports the net increase or decrease in cash and cash equivalents, then the balance at the beginning of the period and the balance at the end.